**Q: Each Claude API call in my agent looks reasonably quick, but whole tasks drag. Where does the time usually go?**

For a multi-turn agent, the dominant term is often the number of model calls. Every call pays its own time to first token (TTFT), the wait before output begins, so a task with many turns pays it many times.

Agent-loop efficiency comes from two directions. One is fewer calls: prefetch predictable tool results into the first user turn, or have tools return more per call. The other is overlap: execute independent parallel tool calls concurrently, or run independent subtasks concurrently as subagents. Start by counting model calls per task, then check each change on your eval.